**Q: How does Claude decide to reach for an MCP tool, and can I nudge it? I'm running `claude-opus-5-6`.**

With a Model Context Protocol (MCP) server attached through the Messages API's MCP connector (beta), `claude-opus-5-6`, like the connector's other supported models, calls a tool when the user's request maps to that tool's described capability. The match can take two forms:

- **Explicit:** the user says "search Jira for open bugs."
- **Implicit:** the user asks "what's blocking the release?" while a Jira server is attached.

General knowledge questions about a connected service are the exception, because Claude answers those directly without a tool call. You can nudge it, too: the system prompt steers how readily Claude calls MCP tools.